Kofi runs a customer-service agent that depends on a remote ticketing service. During a brief outage the service was marked as failed, so his code wrote it off for the rest of the session. Later he noticed it was listed as connected again, although he had done nothing.

His agent is built on the Claude Agent SDK, and the service is a remote Model Context Protocol (MCP) server. After five reconnection attempts fail, such a server reports `"failed"`, or `"needs-auth"` when it needs authorizing again. For an HTTP or SSE server, `"failed"` isn't necessarily final. Claude Code keeps retrying in the background after a transient error, so the server can return to `"connected"` without any call from the application.

Kofi can read the current state with `mcpServerStatus()` in TypeScript or `ClaudeSDKClient.get_mcp_status()` in Python.